Yuki works in Claude Code on the web and often has Claude start additional cloud sessions for side tasks. She notices that these new sessions now compact their conversations sooner than similar ones did in December.

The cause is the auto-compact window, the size that governs a session's automatic compaction. Claude Code 2.1.361 (January 6, 2027) changed Claude Code on the web so that most new cloud sessions that Claude starts use the same auto-compact window as the user's own session. On auto, that is 400K, where it was 1M before.

To change the window, Yuki uses the `/autocompact` command. The change covers most new cloud sessions that Claude starts, so some of them may not follow her session's window.